**MCP credential errors in a Cowork session (Claude Desktop app)**

A Cowork session on your machine in the Claude Desktop app shows these messages when an MCP server rejects a credential:

```text
MCP server "<name>" rejected the credential from its headersHelper (check the helper, then start a new task or chat)
MCP server "<name>" rejected the Authorization header in its config (update it, then start a new task or chat)
```

For the first, check that the `headersHelper` script returns a credential the server accepts. For the second, update the `Authorization` value under `headers` in that server's configuration. `/mcp` isn't available in Cowork, so start a new task or chat afterward. Before v2.1.302, Cowork showed the `run /mcp to reconnect` endings, and the fix is the same.